**Our SIEM holds an `accepted_risk` attestation, but the Compliance API's Security posture response says `matches_profile` with `attestation` null. Is anything worth tracking here?**

Yes. That is row 9 of the daily check: the newest stored activity is `attested`, `changed`, or `renewed` with `accepted_risk`, `attestation` is `null`, and `status` is `passed`, `matches_profile`, or `exceeds_baseline`. The verdict is Expected, and you store a placeholder keyed on the control, a record that stands in for what the response doesn't show.

Pay attention to how it closes. If the placeholder resolves because the attestation appears as `failed_check_accepted_risk`, flag it for review one time, because the accepted risk is now in effect.